`BUSINESS_RULES.md` is the file in which the code-modernization plugin for Claude Code keeps a system's business rules, one card per rule. Every card has a `### RULE-NNN` heading, a Priority and a Confidence, and some cards also carry a suspected defect or an SME (subject-matter expert) question. The plugin's `modernize-review` command reads these cards together with `analysis/$system/RULE_REVIEWS.json`, if that file exists. Any rule already decided there is skipped, and the command tells Claude to say how many rules were skipped.